The Buffer plugin for Claude has ten tools for keeping social media content organized in Buffer, split evenly between reusable post templates and tags. Post templates are managed with:

```
get_post_template
list_post_templates
create_post_template
update_post_template
delete_post_template
```

Tags are managed with:

```
get_tag
list_tags
create_tag
update_tag
delete_tag
```

Each group offers the same five operations, namely get, list, create, update and delete, as shown on Buffer's Claude Marketplace listing.